**Token count fields in Get Per-User Token Usage**

Get Per-User Token Usage, the Claude API's legacy report at `GET /v1/organizations/analytics/user_usage_report` (Claude Enterprise plan, `read:analytics` scope), gives token counts in five fields on each row:

- `uncached_input_tokens`: uncached input tokens processed.
- `cache_read_input_tokens`: input tokens read from the cache.
- `cache_creation`: an object with input tokens for cache creation.
- `output_tokens`: output tokens generated.
- `total_tokens`: the count across all token types, and the value that the default `order_by` sorts on.